**`events/stream` and request concurrency caps in MCP server SDKs**

`events/stream` is the push subscription method of the Model Context Protocol Events extension (SEP-3415, created 2026-10-05), and server SDKs MUST exempt it from any general cap on concurrent requests. Each push subscription is a long-lived request that does not complete until it is cancelled, and one client may hold several of them open, one per subscription.